**Q: Am I right that the Dashboards part of the Zoom Accounts API is all GET requests, with no POST, PATCH or DELETE?**

Yes. In the Accounts reference of the Zoom plugin for Claude (in Anthropic's repository anthropics/knowledge-work-plugins), the Dashboards tag of the Zoom Accounts API holds 26 operations, and every one is a `GET` request under the `/metrics` path. Together they cover chat, client feedback and client versions, CRC port usage, meetings, webinars, meeting quality and Zoom Rooms. Examples include `GET /metrics/chat` for chat metrics, `GET /metrics/meetings` for listing meetings and `GET /metrics/zoomrooms` for listing Zoom Rooms. The Accounts tag differs, because it also includes `PATCH`, `PUT`, `POST` and `DELETE` operations.